The close-management skill belongs to the finance plugin in Anthropic's knowledge-work-plugins GitHub repository and helps Claude manage a month-end close. It tells Claude to track every close task on a close status dashboard with six attributes. Task holds the task name, and Owner holds the person or role responsible. Deadline is written as Day T+N, where T+1 is the first business day after month-end. Status records where the task stands, Blocker states what is blocking the task if it is blocked, and Notes holds any other remarks.